Priya runs IT for a logistics company on the Claude Enterprise plan. Every Friday she compares the company's employee directory with the list of people in the Claude organization, then adds and removes names by hand. She also rebuilds team groups whenever the warehouse reorganizes.

SCIM provisioning is the feature for this job. Available on the Enterprise plan, it keeps a Claude Enterprise organization's membership and groups in sync with the company's identity provider (IdP). Priya connects her IdP to the organization through the WorkOS integration, and two things then sync: members from her SCIM directory, and the SCIM groups that she has pushed from the IdP to WorkOS. The groups need attention, because the ones that sync are those she has pushed. Group membership then determines which capabilities members with custom roles can access, along with group spend limits.